**One of several service accounts in a namespace needs Claude**

A namespace named `inference` might hold many service accounts while only `inference-worker` should call the Claude API. The value `system:serviceaccount:inference:*` is too wide here, since it suits only the case where every account in the namespace maps to the same Anthropic service account. The Workload Identity Federation (WIF) rule should spell out both namespace and name in full and drop the trailing `*`. That full string, `system:serviceaccount:inference:inference-worker`, is the value for the rule's `subject_prefix`.